**Audience priorities in an impact report request**

Audience priorities are what a report's readers care about most, and a user asking Claude for an impact report should state who will read it and what matters to them. The three common nonprofit audiences differ:

- Foundation officers care about cost-effectiveness and scalability.
- Board members need strategic insights and risk assessment.
- Individual donors respond to personal stories and community impact.

The same data tells different stories depending on who needs to be convinced, so this information shapes what Claude emphasizes.